An ad agency's operations developer is building a monthly report of how much each team spends on Claude and which terminals its Claude Code users work in. She already exports transcripts from the Compliance API in a Claude Enterprise organization, and has started estimating tokens from character counts because no usage field turns up.

Neither family of Compliance API session endpoints, local (on users' machines) or remote (in the cloud), returns token usage and cost. Neither returns host and device metadata such as terminal type or workspace paths.

OpenTelemetry logging, available for Cowork and Claude Code, provides both kinds of data, streamed to an OTLP collector that you run. Token usage and cost have a second home in the Claude Enterprise Analytics API. Her spending figures can come from either one, while the terminal and workspace details call for OpenTelemetry logging.